**Pull request review: replacing spiffe-helper in a Go service**

This change lets a Go service authenticate to the Claude API through Workload Identity Federation without spiffe-helper, the tool that writes a token to a file. The service now fetches its JWT-SVID, the signed token that carries its SPIFFE ID, from the SPIFFE Workload API.

```go
import (
	"context"
	"os"

	"github.com/anthropics/anthropic-sdk-go/v2"
	"github.com/anthropics/anthropic-sdk-go/v2/option"
	"github.com/spiffe/go-spiffe/v2/svid/jwtsvid"
	"github.com/spiffe/go-spiffe/v2/workloadapi"
)
// ...
	const audience = "https://api.anthropic.com"

	ctx := context.Background()
	source, err := workloadapi.NewJWTSource(ctx)
	if err != nil {
		panic(err)
	}
	defer source.Close()

	fetchJWTSVID := func(ctx context.Context) (string, error) {
		svid, err := source.FetchJWTSVID(ctx, jwtsvid.Params{Audience: audience})
		if err != nil {
			return "", err
		}
		return svid.Marshal(), nil
	}

	client := anthropic.NewClient(
		option.WithFederationTokenProvider(fetchJWTSVID, option.FederationOptions{
			FederationRuleID: os.Getenv("ANTHROPIC_FEDERATION_RULE_ID"),
			OrganizationID:   os.Getenv("ANTHROPIC_ORGANIZATION_ID"),
			ServiceAccountID: os.Getenv("ANTHROPIC_SERVICE_ACCOUNT_ID"),
			WorkspaceID:      os.Getenv("ANTHROPIC_WORKSPACE_ID"),
		}),
	)
```

**Approved: the provider.** It has the shape `func(ctx context.Context) (string, error)`, it fetches inside the function, and it returns `svid.Marshal()`. The Anthropic Go SDK calls it before each token exchange, so the SVID it presents is unexpired. The go-spiffe JWT source is released with `defer source.Close()`.

**Approved: the client.** `option.WithFederationTokenProvider` receives the function and the four IDs in `option.FederationOptions`. Existing calls to `client.Messages.New`, such as those using `anthropic.ModelClaudeOpus5_6`, need no edits.

**Change requested: the federation rule.** The rule that `ANTHROPIC_FEDERATION_RULE_ID` points to has no `audience` in its `match` block. Requesting the right audience in Go does not restrict what Anthropic accepts. Without the matcher, the rule takes JWT-SVIDs issued for any audience, including tokens this workload fetched for unrelated relying parties. Add `"audience": "https://api.anthropic.com"` to the rule, the same value as the `audience` constant, so that Anthropic rejects SVIDs issued for other services.